Before touching her tabletop-game narrator bot, a hobbyist wants the smallest Python script that sends one message to Claude with an experimental feature switched on, so that she can see the shape of the call.

The feature she picked is context editing, which is in beta on the Claude API under the name `context-management-2025-06-27`. With the Claude Python SDK the request looks like this:

```python
client = Anthropic()

response = client.beta.messages.create(
    model="claude-opus-5-6",
    max_tokens=1024,
    messages=[{"role": "user", "content": "Hello, Claude"}],
    betas=["context-management-2025-06-27"],
)

print(response.content)
```

Two parts make it a beta request. The call goes through `client.beta`, the SDK's namespace for beta features, and `betas` lists the name, which the SDK turns into the `anthropic-beta` header. The string begins with `context-management`, not with the words "context editing", so she copies it exactly. As a beta, the feature may have breaking changes with notice.